**Where to review or raise Google Cloud quotas for Claude Code**

The Google Cloud Console is the place both to see your current quotas and to ask for an increase when you use Claude Code through your own Google Cloud project on Claude Models on Google Cloud (Google managed). Turn to it when the thing keeping Claude Code from reaching Claude on Agent Platform, formerly Vertex AI, is a quota issue.